# Questions and answers: what the server decides in MCP Events

These answers describe the Events extension to the Model Context Protocol as accepted in SEP-3415 (created 2026-10-05, Final). The current specification is authoritative for later changes.

**Who sets the consistency guarantees?**
Each server does. MCP defines no unified model, because upstreams such as Slack, Gmail and PagerDuty differ. A shared model would be too strong to implement everywhere or too weak to help anyone. Servers that need stronger guarantees can implement their own.

**Who sets the heartbeat interval on a push stream?**
The client suggests a value and the server grants one, as with webhook TTLs, and the grant is authoritative. Each side has constraints that the other cannot see. Flaky-network clients want quick disconnect detection, mobile clients want fewer wake-ups, servers want bounded work on idle streams, and intermediaries may close idle connections.

**Who controls how fast events flow?**
For push (`events/stream`), the server picks how often it checks upstream and delivers. For poll (`events/poll`), it throttles the client explicitly with `nextPollMs`. A client that stops reading still slows the server, through TCP flow control or, on stdio, OS pipe buffers.

**How does a client learn that webhooks are being rate-limited?**
The next refresh of the subscription shows `deliveryStatus.throttled` and `retryAfterMs`. They give the client visibility and do not act as backpressure.

**Who creates the `webhook-id` header?**
The server generates it to identify one delivered message. A generated value is always header-safe and has no `.`, so the signed string stays unambiguous. An `eventId`, which identifies the upstream event and may be controlled by the upstream, offers no such assurance. Webhook infrastructure such as Svix generates `webhook-id` itself as well.